**Is `anthropic-version` mandatory when changing a member's role?**

*I'm auditing the headers our client sends to the Claude API. For the call that updates a workspace member, do we have to set the version header, and what would a value look like?*

It is optional. The Claude API's Update Workspace Member endpoint, `POST /v1/organizations/workspaces/{workspace_id}/members/{user_id}`, which changes a user's role in a workspace, accepts `anthropic-version` as an optional header whose value is a string. Anthropic's example request for this endpoint includes it with the value `2026-10-21`:

```bash
curl https://api.anthropic.com/v1/organizations/workspaces/$WORKSPACE_ID/members/$USER_ID \
    -H 'Content-Type: application/json' \
    -H 'anthropic-version: 2026-10-21' \
    -H "Authorization: Bearer $ANTHROPIC_API_KEY" \
    -d '{"workspace_role": "workspace_developer"}'
```